**Order status without handing over the key**

The first version of a print-on-demand shop's support agent called the order API with shell commands, so it needed both `bash` and the shop's API key. The developer wanted the same answers with neither.

A custom tool in Claude Managed Agents (beta) is one that your application runs. It is declared in `tools`, shown here in Python:

```python
{
    "type": "custom",
    "name": "lookup_order",
    "description": "Look up one order by its ID. Returns the status, the items, and the delivery date.",
    "input_schema": {
        "type": "object",
        "properties": {"order_id": {"type": "string"}},
        "required": ["order_id"],
    },
}
```

The shop's backend keeps the API key and makes the request, which leaves the agent with no credential and no shell. The tool can remain on its default policy, `always_allow`, on two conditions: it only reads, and the application checks each call, for instance by confirming that the order belongs to whoever sent the ticket.